**Does it matter when I do deletions in a Zoom BYOS setup? I thought any time of day was fine.**

Timing does matter, according to the BYOS guide in the partner-built Zoom plugin of Anthropic's knowledge-work-plugins repository. Its security best practices for Zoom Video SDK BYOS (Bring Your Own Storage) include deleting during off-peak hours, and the stated reason is to avoid incomplete uploads. BYOS has Zoom write cloud recordings directly to your Amazon S3 bucket during recording, not after the recording completes. The guide does not define specific off-peak hours.